The error code `tool_reference_unresolved` signals a mismatch between a mid-conversation tool change (beta) and the request's `tools` array. It arises when a `tool_addition` or `tool_removal` block, the blocks that offer or withdraw a tool partway through a Claude conversation, references a name that `tools` doesn't declare. The response is a 400 error, and on the Claude API the code appears in `error.details.error_code`.